**Q: Is there a way to let Claude use our privately hosted MCP server without opening inbound ports?**

On Enterprise plans, yes: use an MCP tunnel. Normally a custom connector requires your remote MCP (Model Context Protocol) server to be reachable from Anthropic's IP ranges, which for a server on a private network means allowlisting Anthropic's IP addresses in your firewall. An MCP tunnel takes the place of that allowlisting, so your organization doesn't need to open inbound ports.

Two conditions apply beyond the plan requirement. MCP tunnels aren't available to HIPAA-ready organizations, and you get access by contacting your Anthropic account team. If a tunnel isn't open to you, allowlisting Anthropic's IP addresses remains the way to connect a server on a private network.